To stop decks in Claude Desktop on third-party (3P) from playing YouTube, Vimeo, Loom, or Google Drive videos, and have slides show a link to each video, an admin works in two steps. First, devices move to version 20.3155.0 or later, since older versions don't recognize the setting. Then the admin sets `artifactsEmbeddedVideosEnabled` to `false`:

```json
{
  "artifactsEmbeddedVideosEnabled": false
}
```